`reconciliation` is the TRES Finance GraphQL query that the `tres-recon-gaps` skill (TRES Finance plugin for Claude Code) uses to fetch gaps between ledger and on-chain balances. The skill tells Claude always to pass the `endDate` confirmed with the user and to fetch up to 200 results at a time. The operation, abbreviated to two fields, looks like this:

```graphql
query GetReconciliationGaps($limit: Int, $offset: Int, $endDate: Date) {
  reconciliation(limit: $limit, offset: $offset, endDate: $endDate) {
    totalCount
    results {
      id
      gap
    }
  }
}
```

Variables: `{"limit": 200, "offset": 0, "endDate": "<confirmed-date>"}`